Server-side compaction ranks first among Claude API strategies for long-running conversations: for most use cases it is the primary way to manage context. Context editing, which is in beta behind the header `context-management-2025-06-27`, fills a narrower role. It lets a developer choose particular content to clear from the history, such as old tool results or earlier thinking blocks, and it suits the specific scenarios where that degree of control matters.